# Which Event Does What: `user.interrupt`, `user.message` and `system.message`

A developer who wants to alter a live Claude Managed Agents session (beta, header `managed-agents-2026-04-01`) may reach for any of three events. Each solves a different problem.

The background is the rule for updating a session's agent configuration, meaning its `tools` and `mcp_servers`. The update is accepted only when the session is `idle` and no workflow run is open. With an open run, running or paused, the response is a 400 error even if the status reads `idle`.

| Event | Use it when | What it does | Limit |
| --- | --- | --- | --- |
| `user.interrupt` | The session is `running` and the agent needs an update | Sent by itself, it lets the session become `idle`; wait for that status | It leaves workflow runs open |
| `user.message` | An open workflow run blocks the update | It can ask the agent to stop its runs | The update fails as long as any run is open |
| `system.message` | The agent needs more system-level guidance | It appends guidance mid-session | Only on models that support it; the configured `system` field stays fixed |

The interrupt carries a cost in sessions with async tools. Such a session can remain `running` while the agent does nothing but wait, and interrupting it ends the work that the agent was waiting for.

Open runs also have an exit that involves no event: waiting until every run has ended. Sending `user.interrupt` is no substitute for waiting or for the `user.message`, because the update fails after the interrupt just as it did before.